**`ClientCapabilities.sampling.context` and `ClientCapabilities.sampling.tools` (MCP SEP-1577)**

These are two optional objects that SEP-1577, "Sampling With Tools", added to the capabilities a Model Context Protocol (MCP) client declares. `context` allows a `sampling/createMessage` request to set `includeContext` to something other than `"none"`. `tools` allows that request to carry the `tools` and `toolChoice` params. The proposal was created on 2025-09-30 and reached Final status. It is preserved as a historical record, so the current MCP specification is authoritative.

```typescript
interface ClientCapabilities {
  ...
  sampling?: {
    context?: object; // allows includeContext != "none"
    tools?: object;   // allows tools and toolChoice
  };
}
```